**Literal paths as the rewrite for a flagged `rm` in Claude Code**

A literal path is the rewrite to use for two kinds of `rm` flagged by Claude Code's critical-path check, which protects directories like your home and working directories. The first is a glob or trailing slash under a variable that is normally set, such as `$HOME`. The second is a variable that the same command assigns from a directory-printing substitution:

```bash
D=$(pwd); rm -rf "$D"
```

Changing the target to `"${D:?}"` doesn't clear the check in this second case. That guard only stops the shell when the variable is unset or empty, and this variable isn't empty.